# Worked Example: Three Questions About One Company, Mapped to Daloopa Skills

An analyst is studying a publicly traded company and has three questions. She is considering Daloopa, a Claude marketplace plugin (claude.com/marketplace/plugins/daloopa) whose listing presents it as financial analysis skills powered by Daloopa's institutional-grade data. She checks each question against the listed skills.

**Question 1: How is the company priced against its peers?**
This matches `comps`, which performs trading comparables analysis. The method compares a company with similar traded companies. The skill's description names peer multiples, which are valuation ratios drawn from those companies, and implied valuation, the value that those ratios suggest.

**Question 2: What is the company doing with its capital?**
Here the analyst turns to `capital-allocation`. That skill goes deep on capital deployment, buybacks, dividends and shareholder yield. Buybacks are repurchases of a company's own shares, dividends are distributions to shareholders, and shareholder yield relates what shareholders get back to the company's market value.

**Question 3: What might a good, bad or middling outcome look like?**
The fit is `bull-bear`, a scenario framework for a given company. It covers three cases: the bull case is the favorable view, the bear case is the unfavorable view, and the base case is the central one.

Her final mapping within the Daloopa plugin is peer pricing to `comps`, use of capital to `capital-allocation`, and scenarios to `bull-bear`.